**Turning allowlist enforcement on or off**

The switch that makes an organization's IP allowlist enforced or unenforced is in the organization's settings. The Claude API reports the current state but exposes it as read-only. A call to the beta endpoint `GET /v1/organizations/ip_allowlist` returns an object with `type: "enabled"` if the list is being enforced, or `type: "disabled"` if it isn't. That object is found in the response under the field name `enforcement`.